# Comparing code, architecture and infrastructure debt in the tech-debt skill

Anthropic's Engineering plugin, published in the GitHub repository anthropics/knowledge-work-plugins, includes a skill called `tech-debt` that classifies technical debt into six categories: code, architecture, test, dependency, documentation and infrastructure. Every category comes with examples and an associated risk. Three of them are set side by side here because they describe problems at different levels of a system.

| Category | Examples the skill gives | Risk the skill assigns |
|---|---|---|
| Code debt | Duplicated logic, poor abstractions, magic numbers | Bugs, slow development |
| Architecture debt | Monolith that should be split, wrong data store | Scaling limits |
| Infrastructure debt | Manual deploys, no monitoring, no IaC | Incidents, slow recovery |

**Code against architecture.** The examples of code debt are visible in the code itself: the same logic written twice, an abstraction that fits badly, a magic number (an unexplained literal value). Architecture debt concerns larger structural choices, namely a monolith overdue for splitting or a data store that is wrong for the job. The risks differ accordingly. Code debt brings bugs and slows development, while architecture debt shows up as limits on scaling.

**Code against infrastructure.** Both categories list a risk involving slowness, but different things are slow. With code debt it is development, and with infrastructure debt it is recovery, which the skill pairs with incidents.

**A pattern in the infrastructure examples.** Two of the three describe something absent: no monitoring and no IaC, short for infrastructure as code. The third, manual deploys, describes releases done by hand.